Tom, a high school coach, has both a Function membership and a Claude Pro subscription in the United States. He signed up for both with the same email address and wonders whether Claude can already see his lab results without his having done anything.

It cannot. Claude connects to Function only when the user explicitly chooses to enable the Function Health integration, the connector that lets Function members view lab results and ask health questions in Claude. Enabling it is a deliberate act: Tom would open Settings > Connectors on Claude.ai or the Claude Desktop App, find "Function Health", click "Connect", and log in with his Function credentials.

If he wants to know what happens to the information afterward, Anthropic's Consumer Health Data Privacy Policy describes how Anthropic collects, uses, and protects it. He can read the policy before deciding.